**Code execution tool: which languages, and where does the code run?**

*Claude API. Python only? My machine or somewhere else?*

The code execution tool on Claude Platform runs both Python and Bash. The code runs in a sandboxed container, and the API handles execution, so your application doesn't run what Claude writes. The call appears in the response as a `server_tool_use` block, the block type for tools that the API executes, and you don't reply to it with a `tool_result`.

One version rule applies when you combine tools. If you include a `code_execution` tool alongside the `_20260209` or later versions of web search or web fetch, use `code_execution_20260120` or later. The API rejects older code execution versions next to those web tool versions.